**Expressing "speed is null" in C#, Java, PHP and Rust**

Retrying a refused Claude fast mode request at standard speed through client-side fallback (the SDK middleware that retries on another model) calls for a `null` speed on every entry, and a left-out field is not the same thing. In PHP, chain the setter: `BetaFallbackParam::with(model: $model)->withSpeed(null)`. Rust developers supply `Nullable::Null` as the value. Java's form is `.speed(Optional.empty())`. With the C# SDK, use an object initializer: `new BetaFallbackParam(model) { Speed = null }`.